The Anthropic webinar "Configuring Claude: Guidance for Enterprise Admins" includes a topic on extending Claude's abilities. It covers which connectors, skills and plugins a Claude Enterprise admin should enable first, and what to configure in the Claude app, Cowork and Claude Code. A further topic deals with avoiding common mistakes: the webinar goes over the setup issues that admins hit most often and explains how to prevent them.